Preparing a summary for her university department, Helen wants to separate the Claude settings that someone in the organization actually chose from the ones nobody has touched. Her draft report lumps together everything with "default" in its name, which hides exactly that difference.

The beta Claude Tag API distinguishes the two cases in the `sources` object of a Slack channel, which names the settings level each value comes from. A source of `type: "default"` (`BetaClaudeTagDefaultSettingSource`) means that no settings level sets a value, so the built-in default applies. A source of `type: "slack_default"` means something else: the organization's own Slack defaults supply the value.

Helen's report should therefore compare `type` exactly instead of searching for the word "default". Rows with `default` belong under "set nowhere, built-in behavior", while rows with `slack_default` belong under "set by the organization's Slack defaults".